A backend engineer opens the **Code** tab in Claude Desktop and finds half her tooling missing. The add-on she installed on her own machine still works, but the ones that arrived through her company account are gone. Her terminal has also lost the account-delivered ones.

That split is expected after a Claude Team or Enterprise organization turns plugins and skills off under **Policy** in **Organization settings**. Sessions in the **Code** tab start without the plugins and skills that sync from the organization and from members' accounts. Plugins a member installed with Claude Code on their own computer still load in that tab. The Claude Code command line stops loading the plugins it syncs from members' claude.ai accounts.

An Owner reverses this by turning the switch back on. Changes she made to synced copies that Claude Desktop removed don't come back.